# How to Form a `hover` Call in the Claude API Beta Browser Toolset

In the Claude API's beta Messages reference, `hover` is the browser action that moves the cursor to a coordinate or an element and does not click. Its input type is `BetaBrowserHoverInput`, and the full call is a `BetaBrowserHoverToolUseBlock`.

1. **Pick a target.** The `target` field is a `BetaBrowserClickTarget`, which has two forms. A coordinate target gives `x` and `y` in viewport pixels. A reference target gives a `ref`, such as "ref_7", returned by an earlier `read_page` or `find` result. References are scoped to the tab that produced them and go stale after navigation or a major re-render.
2. **Decide on the tab.** Set `tab_id` (a string or null) to name a tab. Omitting it sends the action to the active tab.
3. **Fill in the block.** Use `type: "tool_use"`, `name: "hover"` and `toolset_name: "browser"`. The `id` must fit the pattern `^[a-zA-Z0-9_-]+$`.

A hover over a referenced element, with an illustrative `id`, looks like this:

```json
{
  "type": "tool_use",
  "id": "call_02",
  "name": "hover",
  "toolset_name": "browser",
  "input": {
    "target": { "type": "ref", "ref": "ref_7" }
  }
}
```

A point on screen is expressed instead as `{ "type": "coordinate", "x": 120, "y": 80 }`.

The block may also include `caller`, an optional `BetaToolUseCaller` that records whether the model made the call itself or a server tool made it for the model. This outer structure is common to `BetaBrowserHoldKeyToolUseBlock`, `BetaBrowserJavaScriptExecToolUseBlock` and `BetaBrowserKeyToolUseBlock`, each with its own `name` and action-specific `input`.